**What is Supersei CRM in the Claude marketplace?**

Supersei CRM is a connector listed in the Claude marketplace on claude.com. Once it is added, a person can operate their Supersei sales CRM by talking to Claude. The listing names seven areas that it covers: leads, calls, WhatsApp, meetings, campaigns, reports and workspace setup. Its one-line summary reads: "Run your Supersei sales CRM from a conversation: leads, calls, WhatsApp, meetings, campaigns, reports and workspace setup, with exactly your permissions." That last phrase means Claude works inside Supersei with the same access as the person it is acting for.